A skill you write for Claude isn't limited to Claude. It can run in another tool as well, on the condition that the other tool has adopted the same standard. This portability comes from Claude's skills conforming to an open standard that other tools can take up. That standard is the Agent Skills specification, and its text is at https://agentskills.io/specification.